**Giving a managed MCP server an image in Claude Desktop**

To attach an image to a managed MCP (Model Context Protocol) server, an administrator encodes a PNG or JPEG as a base64 `data:` URI of at most 4,096 characters. Claude Desktop v3.1623.0, dated 2026-10-20, began reading that URI from the `icon` value of a remote or local `managedMcpServers` entry. A non-blank value in any other form raised a configuration warning and was ignored. On devices running an earlier release, the entry was kept and only `icon` went unread.